Fifteen minutes is how long a `next_page_token` stays valid when paging through meeting search results on the Zoom MCP server. Pages hold 50 results by default and at most 300, set through `page_size`. A keyword goes in `q`, and the UTC datetimes `from` and `to` bound the search, though none of these inputs is required. The Zoom plugin's tool reference attributes this behavior to a read-only semantic discovery tool with the scope `meeting:read:search`, named `search_meetings`.